The maintainer of a film studio's script-breakdown tool has a plan: try the new safeguards for a month, then change the settings back and assume that every stored prompt disappears. The last step won't work.

Once an organization gets access to Enterprise Frontier Safeguards (EFS), a beta on Claude Platform, its workspaces that are configured to retain data may keep copies of API requests and responses. This holds whether they use Anthropic-managed storage or the studio's own bucket. Reconfiguring workspace or organization settings later doesn't remove copies that were already kept.

A kept copy also isn't automatically readable by the studio. The team can read one only if it connects **Safety Case and Transcript storage** or if Anthropic flags that copy for the team's review. The maintainer should check each workspace's retention configuration before the terms are accepted.